**Sizing rate limits per key on an LLM gateway**

An administrator choosing per-key rate limits for an LLM gateway that serves Claude Code has more to consider than the first attempt of each request. After a temporary `429` response or another transient failure, Claude Code tries again on its own. The limit set for each key should account for that behavior, known as automatic retries.